A security engineer at a shipping company found employees opening the Claude app's developer tools and loading half-finished extensions from folders. He wants those entry points gone from the interface.

In Claude Desktop on 3P, the managed-configuration key `developerModeEnabled` ("Allow Developer Mode", a boolean, since version 2.37337.1) lets users turn on Developer Mode. Setting it to `false` makes the app's developer tools and the option to install an unpacked extension unavailable.

Three limits apply. Unpacked extensions that are already installed keep working. An extension folder that someone copies into the app's extensions folder is not blocked. Packaged extensions, the `.mcpb` files, follow `isDesktopExtensionEnabled` and not this key, so he has to control them there.